**Everyone says to cache your instructions. Mine are just a couple of sentences. Can Claude Opus 5 cache something that short?**

No, a couple of sentences falls under the limit. Prompt caching on Claude Opus 5 has a minimum cacheable prompt length of 512 tokens, and a prompt shorter than that can't be cached. Note that the threshold counts tokens, not words or characters. A prompt of 400 tokens misses the minimum, while one of exactly 512 tokens or more qualifies. If your instructions later grow to include long examples or reference text and reach 512 tokens, caching becomes possible. The 512 figure here is the minimum for Claude Opus 5 specifically.